Summarizing seems like grunt work to the author of a geology field-notes assistant, who wants to send the occasional "condense the history" call to whichever model is idle, just once during a busy stretch.

For on-demand compaction on the Claude API (beta `compact-2026-09-04`), once is enough to cause a loss. Thinking in the turns kept after the `compaction` block verifies only if every compaction request since that thinking was produced ran on a model with preserved thinking, the feature that checks replayed thinking blocks against the conversation before them. A single compaction on a model without it stops that thinking from verifying, even if all the other compactions qualified.

The assistant should send each compaction request on the conversation's own model, under its `system`, `tools` and `thinking` settings, rather than handing it to a free worker.